**Q: I'm reading up on Claude via AWS AI Factories and wondering about the ties between the companies. Amazon has money in Anthropic, doesn't it, and did Anthropic say so when it launched this?**

A: Yes on both counts. Anthropic's announcement of Claude via AWS AI Factories included a footnote that reads: "Amazon is an investor in Anthropic." The footnote is attached to the announcement's opening statement, which says that Claude via AWS AI Factories is now available and allows enterprises to run Claude in their own data center on a dedicated deployment that AWS builds and operates. In that offering, Claude is served through Amazon Bedrock inside the AWS AI Factory.